**Q: I'm writing code to store whatever comes back after creating an agent in Claude Managed Agents. What should I expect beyond the fields I sent?**

Expect two kinds of additions to the echoed configuration. First, Claude Managed Agents (beta) fills in defaults for any `model` fields you left out. An example response for an agent created with just `"claude-opus-5-6"` contains:

```json
"model": {
  "id": "claude-opus-5-6",
  "effort": { "type": "medium" },
  "speed": "standard"
}
```

Second, the response adds `id` (for example `agent_01HqR2k7vXbZ9mNpL3wYcT8f`), `type` with the value `"agent"`, `version`, and the timestamps `created_at`, `updated_at`, and `archived_at`. In that same example, `version` is 1 and `archived_at` is `null`.